A developer allowed the hostname of a keyless MCP server so Claude could call it from Slack. The hostname and port are correct, yet the calls keep failing.

The likely cause is the method setting on the Claude Tag domain entry, the setting that allows a hostname with no credential. Under **Advanced** in the **Add a domain** dialog, an entry defaults to **Read-only**, which permits `GET`, `HEAD`, and `OPTIONS`. An MCP server involves `POST` requests, as does `git clone`, so such a host needs **All methods** or **Custom**. An existing entry can be changed with **Edit** in its menu under the bundle's **What's in it**.

To allow only some paths on the host, the developer enters regular expressions under **Path patterns (optional)**, for example:

```
^/api/
```

Agent Proxy applies the edit within about a minute of saving.